A podcast producer named Ines runs a small service that captures audio from her Zoom interviews. Guests often turn up ten minutes late, and by then the service has already stopped waiting.

The relevant setting appears in the RTMS bot example of the Zoom plugin, a partner-built plugin for Claude. RTMS stands for Real-Time Media Streams, and such a bot cannot connect until Zoom sends the `meeting.rtms_started` webhook. How long it waits for that webhook is set by `webhook_wait_timeout_ms`, which defaults to 300000 milliseconds, or 5 minutes.

According to the example, the value should be increased when meetings may start late, which is Ines's situation. It should be decreased when fast failure detection is needed, for instance by someone who would rather learn quickly that no webhook is coming. The environment variable `RTMS_WEBHOOK_WAIT_TIMEOUT_MS` overrides the default.